Before she approves a budget, Leila, the head of e-commerce at a cosmetics brand, wants some evidence that an AI agent helping customers shop changes what they buy. She needs figures for a slide, along with a clear note on who reported them.

Anthropic gave two figures in its Sep 2, 2026 changelog entry on the commerce agents blueprint, a working reference for building shopping and merchant agents. According to Anthropic, retailers running shopping agents on Claude had seen carts up to 35% larger and shoppers 60% more likely to complete a purchase. A shopping agent is one that acts for the customer. On her slide Leila should keep the words "up to" beside the 35%, since that number is the top of what was seen. She should also attribute both figures to Anthropic's report of what those retailers had seen.